`onMixedAudioRawDataReceived(AudioRawData* data_)` and `onOneWayAudioRawDataReceived(AudioRawData* data_, IZoomVideoSDKUser* pUser)` are the raw audio callbacks that the Zoom plugin's video-sdk/linux skill overrides on `IZoomVideoSDKDelegate` in the Zoom Video SDK for Linux. The first delivers the mixed audio of all participants, and the second delivers the audio of an individual user. The PCM content of an `AudioRawData` object is read through `GetBuffer()`, `GetBufferLen()` and `GetSampleRate()`.

```cpp
virtual void onMixedAudioRawDataReceived(AudioRawData* data_) override {
    // Handle mixed audio (all participants)
    char* buffer = data_->GetBuffer();
    unsigned int len = data_->GetBufferLen();
    unsigned int sampleRate = data_->GetSampleRate();
    // Process PCM audio
}
```